Clarified prioritization of intents helps a Claude ticket classifier handle interactions in which the customer presents multiple issues. The developer explains in the prompt how intents are prioritized relative to one another. With that information, Claude can better rank the intents it extracts and identify the primary concern. Lacking it, a router built on a model such as `claude-haiku-5-5` might have difficulty determining which issue matters most.